Room for documents, code, and conversation history can shrink in a Claude conversation when many services are connected. The cause is the overhead of connectors: every one of them occupies some conversation space, and the amounts add up across a large library. A user with just a few connected services will seldom notice it. The Tool access setting, open to all users on Claude, Cowork, Claude Desktop, and Claude Mobile (iOS and Android), exists to manage that overhead.